**New to Managed Agents on Kubernetes. My agent needs to run Python scripts. Can I just tell it in the prompt to set Python up first?**

That won't work with the `cma-sandboxes` Helm chart, which runs one Claude Managed Agents (beta) sandbox per session on your cluster. The chart starts the sandbox image as a non-root user on a read-only root filesystem, so an agent can't install packages during a session, whatever the prompt says.

The image that Anthropic publishes is Alpine Linux with `bash`, `curl`, `jq`, and the `ant` CLI. Additional tools, Python and Git among them, have to be built in ahead of time. That means building your own images from the repository at the release's tag, pushing them to your registry, and setting the chart's `image.registry` to that registry.